Tomás, the only operations person at a game studio, has been told to send the team's Claude Code traffic through the studio's own proxy and have it see who made each call. He knows the proxy's address and key but not what to write in the configuration.

A Claude apps gateway handles this with one entry under `upstreams:` in `gateway.yaml`, the list that says where inference goes:

```yaml
upstreams:
  - provider: anthropic
    base_url: https://upstream-gateway.internal.example.com
    auth:
      api_key: ${PROXY_KEY}
    forward_user_identity: true
```

Here `base_url` names his proxy, `${PROXY_KEY}` is an environment variable that the gateway resolves at boot, and `forward_user_identity: true` adds developer identity headers to each forwarded request. The gateway must run Claude Code v2.1.233 or later. The address has to be a proxy the studio operates, since developer emails are sent there.